# The Cloudinary Plugin for Claude: An Overview

The Cloudinary plugin is listed in the Claude plugin marketplace on claude.com. It brings Cloudinary's media management platform into Claude, so a user can upload, organize, transform and optimize images and videos by asking in natural conversation, without leaving the chat.

Two kinds of parts make up the plugin: MCP servers and skills.

## Five MCP servers

The plugin connects five MCP servers, and together they cover these areas of Cloudinary:

1. Asset management
2. Environment configuration
3. Structured metadata
4. AI-powered image and video analysis
5. Automated media workflows, which go by the name Mediaflows

## Two skills

Alongside the servers, the plugin includes a transformations skill and a documentation skill.

The transformations skill works with Cloudinary delivery URLs. A user describes the desired result in natural language, and the skill both builds the delivery URL and validates it.

The documentation skill has a different job, which is to fetch live Cloudinary docs. According to the plugin's marketplace listing, fetching the live docs keeps responses accurate and backed by official references.

## Summary

| Part | Number | Purpose |
|---|---|---|
| MCP servers | Five | Asset management, environment configuration, structured metadata, AI-powered analysis, Mediaflows |
| Transformations skill | One | Builds and validates delivery URLs from natural language |
| Documentation skill | One | Fetches live Cloudinary docs |